Elena's code-review bot asks the main model to work as hard as it can. When a declined request passes to her backup model, she wants to know whether that same level of thoroughness carries over.

The setting is `output_config.effort` in the beta Claude Messages API, with values `low`, `medium`, `high`, `xhigh` and `max`. Under the `server-side-fallback-2026-07-01` beta header, a `fallbacks` entry that leaves out `effort` uses the request's `effort` when the fallback model supports that level with the attempt's `thinking`. The attempt runs at the fallback model's default effort in three cases: the request sets no `effort`, the model doesn't support the level, or the entry sets `effort` to `null`.

Elena can also name a level for the backup attempt:

```json
{
  "output_config": {"effort": "max"},
  "fallbacks": [
    {"model": "SUBSTITUTE_MODEL", "output_config": {"effort": "high"}}
  ]
}
```